`subbly-cart-and-checkout` is a component of Subbly Ecommerce Toolkit, the Claude marketplace plugin that connects an AI assistant to the Subbly ecommerce platform. It helps write storefront code for the Subbly cart and checkout. That includes loading the hosted cart widget, `SubblyCart.js`, and using `useSubblyCart` to add items to the cart. The items named in its description are products, plans, variants, bundles and surveys.